ChatAndBuild, an AI-powered no-code app development platform, used Claude to help its users build 100+ AI applications daily, according to Anthropic's case study. That daily output spanned 40+ languages and came with what the case study calls production-quality code generation. Users needed no coding experience and worked in natural language.